# Keys and menus to relearn in Claude Code 2.1.286

Claude Code 2.1.286 (September 30, 2026) changed how several keys and screens respond. The table pairs each one with its behavior from that release on.

| Key or screen | Behavior since 2.1.286 |
|---|---|
| `/hooks` | Opens on one list of configured hooks, grouped by event |
| Theme picker | Scrolling list that fits the terminal |
| Output style picker | Opens on your current style |
| Ctrl+G | External editor opens on the line of the prompt's cursor, if the editor takes a line number |
| ctrl+enter | Moves a skill's own shell command to the background |

**Hooks.** Viewing a hook used to take three presses of Enter. With the single grouped list, it takes one.

**Pickers.** The theme picker previously pushed its preview off screen, and the scrolling list fixed that. The output style picker previously opened on Default. It also gained each style's description on the line under the style's name. In both pickers, number keys stopped selecting an entry.

**External editor.** Ctrl+G opens the prompt in an external editor. The jump to the cursor's line applies only to editors that accept a line number.

**Send now.** The key ctrl+enter is called send now. It used to end a skill's own shell command, and the release made it background that command. In a subagent's view, it moves the subagent's running command to the background so that your message is read right away.